A developer wants a Claude-powered museum audio-guide writer to pass more eval cases without becoming more expensive to run. Her homemade script crowns whichever round has the top score and ignores cost entirely.

The `/claude-api hillclimb` loop, which changes an app and reruns a fixed eval each round, records intent in the `goal` field of its state file `_state.json`. The field names the metric or perf field being optimized (a perf field is a measurement such as cost or latency), its direction, and the metrics that must hold. Her aim is written as:

```json
{ "goal": {"target": "pass", "direction": "higher", "hold": ["cost_usd"]} }
```

The `best` round is then picked against this goal rather than blindly against the report's headline metric. For her, `pass` must rise while `cost_usd` holds.